Workspace folders are the folders on a user's computer that the user attaches to a session in Claude Desktop on third-party (3P). A session can have one workspace folder or several. Once a folder is attached, the agent can read the files inside it, create new files there and modify existing ones. It can also run code against those files, and that code runs inside the sandbox VM. Standard Claude Desktop works directly with local files in the same way.